**`HTTPS_PROXY` and `NODE_EXTRA_CA_CERTS` under the Enterprise Admin Console**

`HTTPS_PROXY` and `NODE_EXTRA_CA_CERTS` are the proxy and certificate variables for Claude Code in the terminal and in VS Code. The Enterprise Admin Console, which applies an organization's settings to developers who sign in from Claude Code, can't set either one. Once an organization moves its settings out of `managed-settings.json`, an MDM profile, or a registry policy and into the console, each developer sets these variables personally, either in the shell or in their own settings file.